A graduate student has forked Anthropic's collection of example code for building with Claude and wants to know what she will be asked to fill in before she sends her changes back. The answer is a file in the GitHub repository anthropics/claude-cookbooks: the pull request template, stored at `.github/pull_request_template.md`. A pull request, or PR, is a proposal to merge a contributor's changes into a repository.

The template has five sections, in this order:

1. Description
2. Type of Change
3. Cookbook Checklist (if applicable)
4. Testing
5. Additional Context

She can draft her answers under those headings in advance. The checklist is meant for new cookbooks or significant updates to existing ones, which is why its heading says "if applicable." Additional Context, the last section, takes screenshots, other information about the pull request, and links to related issues, documentation or discussions.